A computer science student building a study-group video app for Windows is typing out two event handlers in C++, one for people arriving and one for camera changes. She copied the first handler's parameters into the second and wonders whether the two signatures should really match.

They differ in the first parameter. In the Zoom Video SDK for Windows, as shown in the Zoom plugin's video-rendering example in Anthropic's knowledge-work-plugins repository, `onUserJoin` receives an `IZoomVideoSDKUserHelper*`, while `onUserVideoStatusChanged` receives an `IZoomVideoSDKVideoHelper*`. The second parameter is the same in both, an `IVideoSDKVector<IZoomVideoSDKUser*>*` holding the user list.

```cpp
void onUserJoin(IZoomVideoSDKUserHelper* helper,
                IVideoSDKVector<IZoomVideoSDKUser*>* userList) override

void onUserVideoStatusChanged(IZoomVideoSDKVideoHelper* helper,
                               IVideoSDKVector<IZoomVideoSDKUser*>* userList) override
```

Both handlers go through the list with `GetCount()` and `GetItem(i)`. Of the two, the example subscribes to remote video only in `onUserVideoStatusChanged`, because video may not be ready yet in `onUserJoin`.